**Q: I found a browser-based IDE that asks for my Claude API key. What am I handing over if I add it?**

You are giving the developer of that tool access to your Claude Console account. The same holds for any third-party tool or platform that receives your key, whether it is a web-based IDE, a cloud provider or a CI/CD platform. Decide by reputation: if you don't trust the provider, don't give it your Claude API key.

If you do trust it, how you add the key still matters. Always store it as an encrypted secret with the third-party provider, and never write it directly into your code or configuration files.